**Q: Claude API tools: what kinds are there, and what separates them?**

The main dividing line is where the code runs. Every tool on the Claude API belongs to one of three buckets, and the bucket tells you what your application has to do:

- **User-defined tools** are client-executed. You write the schema, run the code, and return the results.
- **Anthropic-schema tools** are also client-executed. Anthropic publishes the schema for tools such as `bash` and `text_editor`, and your application handles execution.
- **Server-executed tools**, such as `web_search` and `code_execution`, run on Anthropic's side. You enable the tool in your request, and Anthropic runs the code.

"Client-executed" means that your application performs the operation, which is true of the first two buckets.